**`claude plugin test` time limit**

`claude plugin test` runs a Claude Code mod's tests, which live in files whose names end in `.test.ts` or `.test.tsx`.

```
claude plugin test
```

One test has 5 seconds unless it sets `timeoutMs`. The limit applies to each test on its own, and the test itself is where a different value is set.